A custom tool call that sits waiting in a Claude Managed Agents (beta) session, even though an up-to-date tool runner or environment worker is in use, may simply be missing its approval. Those SDK components leave the decision on `ask` calls to your application. For every custom tool call with an `evaluated_permission` of `ask`, your code passes the call's event ID as `tool_use_id`, sets `result` to `"allow"` or `"deny"`, and sends both in a `user.tool_confirmation` event.